Calling `mcpTools()`, a beta helper from `@anthropic-ai/sdk/helpers/beta/mcp` in the Anthropic TypeScript SDK, yields a value for the `tools` field of `toolRunner()`, the method that passes Claude's tool inputs to the right tool and returns the results. The first argument is the list from `mcpClient.listTools()`. The second is `mcpClient`, the connected Model Context Protocol (MCP) client.

```typescript
const { tools } = await mcpClient.listTools();
const finalMessage = await anthropic.beta.messages.toolRunner({
  model: "claude-opus-5-6",
  max_tokens: 1024,
  messages: [{ role: "user", content: "Use the available tools" }],
  tools: mcpTools(tools, mcpClient)
});
console.log(finalMessage.content);
```